**Limits of the Zoom Video SDK command channel**

The command channel, the Zoom Video SDK's path for custom messages between participants, has four limits in the Linux guide of the partner-built Zoom plugin in Anthropic's knowledge-work-plugins repository. The maximum message rate is 60 messages per second. The maximum message size is given as "~1KB recommended". Reliability is best effort, so delivery is not guaranteed. Scope is restricted to the same session.